Design systems can end up with several ways of doing a single thing. A team can stop that growth by having every designer run an identical search for existing patterns, invoked in one line, before the design critique (crit). Its component inventory, ownership map and performance lookups travel along with the check. What a user shares with teammates to achieve this is their customized `/pattern-audit` skill, created by asking Claude to save a pattern consistency audit from Claude Cowork.